`role` moved to the front of the parameter list of `MessageParam::with()` in the Claude API PHP SDK for API version `2026-10-21`. A positional call has two possible fixes: swap the arguments, or call `with()` on the class for the role, which has no `role` parameter.

```php
// Before
MessageParam::with('Hello, Claude', 'user');

// After, either form
MessageParam::with('user', 'Hello, Claude');
UserMessageParam::with('Hello, Claude');
```

If the old order is left in place, PHP throws `UnhandledMatchError`, and PHPStan, the static analyzer, gives no warning about it. The error is a `TypeError` when `content` is a list or `role` is an enum case.